**Opting into an idle timeout for Claude Code question dialogs**

Someone who wants a Claude Code question dialog to carry on after sitting idle has to ask for that explicitly as of version 2.1.200. Running `/config` gives access to the idle timeout. The step is needed because the release switched off auto-continue as the default for these dialogs, which Claude Code calls `AskUserQuestion` dialogs.